**Requests that are never routed directly to a fallback model by an earlier fallback**

A Claude API request carrying `"thread": {"type": "continue", "previous_message_id": "<previous id>"}` is not steered to a fallback model on account of an earlier fallback, and if it falls back itself, it doesn't set up such steering for later requests. Organizations or workspaces with zero data retention or customer-managed encryption keys are exempt from the steering as well. The mechanism that these message thread (beta) continue requests and these accounts stay outside of is the sticky routing of server-side fallback.